Before planning a script that edits Bundle instructions or attaches Bundles to Slack channels, check the organization type first, because this work is open to Claude Enterprise organizations only. Next, account for release status: the feature is still in beta and is identified by the header value `experimental-claude-tag-2026-10-21`. The interface that carries these reads and changes to Claude Tag Bundles is the Claude Tag API.